One thinking type must be set at the top level of a Claude API request and never inside a fallback entry. In the server-side fallback beta, which reruns refusals on the models listed in `fallbacks`, putting it in an entry's `thinking` returns a 400 error. The entry can use another type, or the request itself can carry the setting, which is `between_tools`:

```json
{ "thinking": { "type": "between_tools" } }
```